**I'm new to compaction in the Claude API. What counts as a "kept turn", and do I have to worry about the thinking rules for them?**

Kept turns are whatever turns come after the compaction block, which is the API-written summary that stands in for older messages. They arise in two ways. You may have left some recent turns out of the compaction request on purpose, or new turns may have arrived while the API was writing the summary in the background.

The rules about keeping their thinking valid concern you only when two things are both true: you send thinking blocks back to a model with preserved thinking (claude-opus-5-5, for example), and you keep turns after the compaction block, after a summary you wrote, or after a cut. Otherwise you can ignore those rules. Compaction with preserved thinking is in beta under `compact-2026-09-04`.